**Short on eval money for combination runs. I plan to keep only the single fastest Claude configuration and test every change on it. Sound?**

That reverses the order. A measured latency search for a Claude API workload weighs many speed changes on an eval, and when the budget can't run every combination (a set of changes switched on together), it trims the list of changes first. The survivors are the changes with the largest measured effects, plus any that moved the second wait, the latency measure tracked beside the chosen one.

Configurations, meaning model, effort and thinking settings taken together, are cut only after that. Even then you keep the best one for each of the search's two results: the fastest at no more than today's cost, and the fastest within the cost limit.